Chemistry teachers use a Rust quiz generator that now and then gets a declined request back from Claude. The developer wants a second model to try automatically, and she looks for a client-side layer to plug in.

Anthropic's Rust SDK (in beta) has no refusal fallback middleware. The replacement is server-side `fallbacks`, a beta feature used through `client.beta().messages()`. Setting a beta field doesn't add its header, so `add_beta()` must be called too. On a platform without server-side `fallbacks`, the retry is the application's job: it sends the request again on the fallback model. A refusal is visible in the stop reason:

```rust
use anthropic::types::messages::StopReason;

match message.stop_reason {
    Some(StopReason::Refusal) => {
        // retry on the fallback model here
    }
    _ => println!("{}", message.text()),
}
```